**Reviewing a generated page for four tired habits**

A developer looking over a page built with Claude Opus 4.5 or Claude Opus 4.6 can check four things. Is the text set in Roboto, Arial, Inter or a system font? Does the color scheme rest on a cliché, above all a purple gradient over white? Are the layout and components arranged in a predictable way? Does the design feel cookie-cutter, with no character specific to its context? Those four traits are the ones Claude is told to avoid in Anthropic's sample system prompt snippet tagged `<frontend_aesthetics>`.